# Troubleshooting Briefing: Rejected Federation Rules and Failed Exchanges

`anthropic_federation_rule`, part of the Anthropic Terraform provider (public beta), is an authorization rule that exchanges an external OIDC identity for an Anthropic OAuth access token. Its constraints apply at two moments: when the rule is written and when a token is requested.

## When the rule is written

- **A 409 response.** The `name` is already taken. Names are unique within the organization and take the form of a slug with lowercase letters, digits and hyphens only.
- **A scope outside the allowed pair.** For `oauth_scope`, an OAuth caller can set `workspace:developer` or `workspace:inference` and nothing else. Granting `org:admin` or any other scope has to be done in a Console session.
- **A `match` that is too loose.** The conditions on the verified JWT must include `subject_prefix`, `claims` or `condition`. Three configurations do not meet this on their own: a wildcard-only prefix like `*`, an `audience`, and an `iss` claim equal to the issuer's own `issuer_url`.

## When a token is requested

- **An archived rule.** If the read-only `archived_at` attribute has a value, the rule rejects token exchange. `archived_by_actor_id` identifies the user (`user_`) or service account (`svac_`) responsible.
- **Missing workspace membership.** Each token is scoped to one workspace. Where the rule is enabled via `workspace_ids` or `applies_to_all_workspaces`, the target service account has to belong to that workspace. Membership of the default workspace is implicit. Rules holding only the legacy `workspace_id` binding skip this check.